**Enterprise Managed Users (EMU) and Code Review**

Enterprise Managed Users (EMU) on GitHub Enterprise Cloud affects how an organization authorizes Claude for Code Review for Claude Code, the pull request reviewer on Team and Enterprise plans. Authorize Claude while signed in with the managed account and with an active SSO session. No separate enterprise-level approval step exists. This is one of the checks to make when repositories don't appear in the admin panel after installing the Claude GitHub App.